The address api.pagespool.com is where the component called Pagespool for Chart.js connects. That component is one half of a pair; its companion is named graph-maker and is meant for cases where a person wants numbers shown as a graph or chart. Together the two make up what is included in the Claude marketplace plugin that Pagespool publishes as Graph Maker.